Reasoning that a newer reviewer must be better, Dmitri, a backend lead, names Claude Opus 5 as the model to vet the commands Claude runs on its own. His debug log then shows a different model doing the checks.

In Claude Code's auto mode, that reviewer is the classifier, and `CLAUDE_CODE_AUTO_MODE_MODEL` (v2.1.302 or later) selects it. Claude Code doesn't accept Claude Opus 5 or later, or Sonnet 5.5 or later, in that role. With one of them set, the default classifier model, normally Claude Sonnet 5, checks the actions instead. Dmitri needs to set another model by its full ID, for instance Claude Sonnet 4.6 in `~/.claude/settings.json`:

```json
{
  "env": {
    "CLAUDE_CODE_AUTO_MODE_MODEL": "claude-sonnet-4-6"
  }
}
```